**Advisors for `claude-haiku-4-5` and `claude-sonnet-4-6` (Claude API advisor tool, beta)**

In the Claude API's beta advisor tool, the executor is the request's top-level `model`, and the advisor is the `model` in the tool definition that gives it strategic guidance. The executors `claude-haiku-4-5` and `claude-sonnet-4-6` share one list of 17 valid advisors: `claude-mythos-5-2`, `claude-fable-5-2`, `claude-mythos-5-1`, `claude-fable-5-1`, `claude-mythos-5`, `claude-fable-5`, `claude-opus-5-6`, `claude-sonnet-5-6`, `claude-opus-5-5`, `claude-opus-5`, `claude-opus-4-8`, `claude-opus-4-7`, `claude-opus-4-6`, `claude-sonnet-5-5`, `claude-sonnet-5`, `claude-haiku-5-5` and `claude-sonnet-4-6`. An invalid pairing returns `400 invalid_request_error`. This tool definition is valid with either executor:

```json
{
  "type": "advisor_20260301",
  "name": "advisor",
  "model": "claude-opus-4-6"
}
```